**New builds in a Plugins API release pipeline when the scan blocks**

At the new-build stage of a Plugins API release pipeline, the plugin is already pinned, meaning a version is served only when someone chooses it. Members therefore keep the served version while the content scan blocks the new build. To check again, skip the upload in a later run and begin at the step **Check the new version's scan**, using the ID you kept. Later builds can still be uploaded. Once you promote a later build, stop checking this one.